An agent that must run with exactly the MCP servers its code declares needs the CLI to disregard MCP configuration found at the project, user and global levels. Version 0.1.74 of the Claude Agent SDK for Python introduced a switch for this deterministic behavior, leaving `mcp_servers` as the only place the servers come from. The switch is `strict_mcp_config` on `ClaudeAgentOptions`, and it takes effect when set to `True`.

```python
options = ClaudeAgentOptions(
    strict_mcp_config=True,
    mcp_servers=my_servers,  # defined elsewhere in the application
)
```